Adding an agent (Claude's identity in one Slack channel), or a change in an agent's ID, calls for an edit to any VPC Service Controls ingress rule that lists agents individually. The value to put in these rules isn't new either. For a Google Cloud identity connection in Claude Tag, reuse the member you already granted access to, in its `principal://` or `principalSet://` form, as the rule's federated identity.